Kwame administers repository access. A contractor left a project yesterday, and Kwame wonders whether the contractor's background agent still hears about pushes, and whether hearing about one lets it change anything.

MCP Events, the Beta extension to the Model Context Protocol, requires authorization at every step. At subscribe time, the server verifies that the principal, meaning the identity making the request, may subscribe with the given arguments. At delivery time it checks permission again. Once access is revoked, the server terminates the subscription, so the contractor's feed ends.

Kwame's second worry has an equally direct answer. Receiving an event never authorizes an agent to act. Any follow-up tool call the agent makes in response, such as reading or changing something in the repository, goes through normal MCP authorization on its own.